**Should I worry that Claude Opus 4.8 makes fewer tool calls than I expected? Our analyst assistant has several tools wired up through the Claude API, yet the call count stays small.**

A small count is not automatically a problem. Claude Opus 4.8 tends to favor reasoning over tool calls, and in most cases that tendency produces better results. When your workload does need more tool use, raise the effort parameter, the setting that trades Claude's capability against speed, cost and token spend. Higher effort is a useful lever for increasing tool usage, especially in knowledge work such as an analyst assistant's. Expect the trade-off that comes with effort in general: more tokens spent in exchange for more capability.